A person with promotional emails to clean up can use Claude in Chrome for the job. Claude Academy has a practical example of this task among the everyday examples at academy.claude.com/use-cases, marked with a time of 15 minutes. The example to look for is titled "Clean up promotional emails".